Updating a meeting survey in the Zoom Meetings API takes a `PATCH` request, operation `meetingSurveyUpdate`. Reading the survey is a `GET` (`meetingSurveyGet`) and deleting it is a `DELETE` (`meetingSurveyDelete`). No separate paths are involved, since all three requests go to `/meetings/{meetingId}/survey`, where `{meetingId}` identifies the meeting. This trio is the whole Surveys tag in `meetings.md`, the endpoint inventory of the partner-built Zoom plugin in the anthropics/knowledge-work-plugins repository.

```http
PATCH https://api.zoom.us/v2/meetings/{meetingId}/survey
```